# How to enable Claude in Chrome and set site permissions on a Team or Enterprise plan

Claude in Chrome is the browser extension that lets Claude work on the page a user already has open in Chrome, with the accounts the user is already signed in to. Its starting state depends on the organization:

- On a Team plan, the extension is on by default.
- On an Enterprise plan, it turns on by default unless the organization has already disabled it.
- In an organization that has enabled HIPAA, it stays off until an Owner or Primary Owner turns it on in **Organization settings**.

## Switch the extension on or off

1. Open the Claude in Chrome settings at `https://claude.ai/admin-settings/browser-extension`.
2. Expect one of two pages, depending on your layout: **Organization settings > Claude in Chrome**, or **Browser access** in **Organization settings > Capabilities**.
3. Turn Claude in Chrome on or off.

## Edit the allowlist and blocklist

1. Under **Browser access**, select **Manage site permissions**.
2. When there is no **Browser access** section, go to **Organization settings > Claude in Chrome** and find the lists under **Site permissions**.

These two lists reach further than the extension. They also govern the built-in browser, which is the browser in the side panel of Claude Desktop, and that coverage includes the browser in Claude Code. An entry that you add with Chrome users in mind therefore affects people who only use the built-in browser. Anthropic recommends a restrictive allowlist for organizations that handle sensitive data.